**Claude Code hook additions, versions 1.0.58 to 1.0.68**

`CLAUDE_PROJECT_DIR` is an environment variable for hook commands, added in Claude Code 1.0.58. PermissionDecision was exposed to hooks in 1.0.59, including the "ask" value, and that release also let the UserPromptSubmit hook support `additionalContext` in its advanced JSON output. `systemMessage` is a field in hook JSON output for displaying warnings and context, added in 1.0.64. `disableAllHooks` is a setting that arrived in 1.0.68.